**An offline reviewer that still sees its inputs**

A documentation-linting product needs an agent to read a repository and some uploaded style guides, with no reason to contact outside sites. The developer worries that cutting off the network will also cut off those inputs.

In Claude Managed Agents (beta), a cloud environment with `limited` networking and no other networking fields allows no hosts at all. Files, memory stores and GitHub repositories attached to the session nevertheless remain available. In Python:

```python
environment = client.beta.environments.create(
    name="docs-lint",
    config={
        "type": "cloud",
        "networking": {"type": "limited"},
    },
)
```

If a linter script in the sandbox makes a request on port 80 or 443 and it is refused because the host is not allowed, the response is a 403 naming the blocked host. The developer can then decide whether that host belongs in `allowed_hosts`.